Code that depends on the order of listed documents, or on `path_prefix` and `depth`, needs no adjustment when you replace one Claude Managed Agents beta header with the other. The server defines the order and keeps it stable whether the request carries `agent-memory-2026-07-22` or `managed-agents-2026-04-01`. The two must never go out together on a memory store call, and Amazon Bedrock should not be sent `agent-memory-2026-07-22`. The endpoint with this header-independent behavior lists the memories in a memory store (beta): `GET /v1/memory_stores/{memory_store_id}/memories`.